**We don't license Luminance or Kira. As I understand it, the Corporate Counsel Plugin can still do extraction without them. True?**

True. In Anthropic's Corporate Counsel Plugin (`corporate-legal`, part of the claude-for-legal repository), AI tool handoff to Luminance or Kira is optional. The handoff is the job of the M&A module's ai-tool-handoff skill, described as a Luminance/Kira integration for bulk extraction with a QA layer. Whether it comes into play depends on your practice profile, the configuration file stored at:

```
~/.claude/plugins/config/claude-for-legal/corporate-legal/CLAUDE.md
```

If that file says no tool is used, all extraction runs through the plugin's direct skill.